A book club organiser asked her volunteer developer, Tomasz, for a sidebar that always lists who is in the call, including people who rename themselves or mute halfway through.

Three participant events in the Zoom Video SDK for Web keep such a list current. `user-added` fires when one or more participants join the session, `user-removed` fires when they leave, and `user-updated` fires when participant properties change, such as name, mute or video. Each one delivers an array of `Participant` objects rather than a single person, so the handler should go through every entry.

```typescript
client.on('user-added', (payload: Participant[]) => {});
client.on('user-removed', (payload: Participant[]) => {});
client.on('user-updated', (payload: Participant[]) => {});
```

Tomasz adds rows on `user-added`, deletes rows on `user-removed`, and redraws existing rows on `user-updated`.